During the final week before a print run, a magazine publisher freezes its layouts. Editors work with Claude on Claude Enterprise, and a developer currently reads transcripts each evening to spot requests that touched frozen pages. By then the changes have already happened.

Inference hooks move that decision earlier through a verdict round trip. The content the organization chose to check, prompts and tool calls by default, goes to the publisher's AI security server. Each item is held until the server returns allow or deny, before Claude processes it.

An Owner or Primary owner turns on **Allow for your organization** under **Data and privacy**, connects the server, and turns on **Enforce verdicts**. With **Mode** set to **Shadow mode**, verdicts come back but a deny blocks nothing. With **Allow the request** or **Block the request**, a deny blocks the request. Only Claude Enterprise organizations have Inference hooks.